Extra engineering time belongs in the plan when a Managed Agents project on Claude Models on Google Cloud (Anthropic managed) is going to host its own sandboxes. The worker code has to come from the team itself. A procedure learned on another platform, with an environment key and a ready-made worker, has no use here, because both pieces are excluded. What the team ends up building is its own self-hosted worker.